**Monitoring shows zero failures, yet some answers clearly got no advice**

*We alert on failed API requests. Is it possible the advisor breaks without tripping that?*

Yes. A failed advisor call doesn't fail the Messages API request. With Claude's advisor tool (beta), the executor model receives the error and keeps working without further advice, so request-level monitoring never sees it. Look inside the response content for an `advisor_tool_result` block whose `content` has the type `advisor_tool_result_error`, and record its `error_code`:

```json
{
  "type": "advisor_tool_result",
  "tool_use_id": "srvtoolu_abc123",
  "content": {
    "type": "advisor_tool_result_error",
    "error_code": "overloaded"
  }
}
```

Counting those blocks gives you the advisor failure rate.